"Is it stuck?" asks a developer on a language-learning app, watching a deploy pipeline pause at `helm install`. When the step finishes, he looks for the Job that did the work and finds none. He is installing the Anthropic Helm chart for MCP tunnels on Claude Platform (research preview) with programmatic access, so Claude can reach a vocabulary MCP server.

Both observations are normal. In this mode the chart's setup component authenticates through Workload Identity Federation, fetches the tunnel token, generates a CA and server certificate, and registers the CA with Anthropic. It runs as a Helm pre-install hook Job, so `helm install` does not return until that Job completes. After a successful run, Helm removes the Job by itself, which leaves nothing to clean up.

A real failure looks different: `helm install` ends with a hook error, and the troubleshooting topic to check is setup component authentication failures.